"I know which jobs a machine could do. What do I have to spell out so they happen without me?" asks Mei, who founded a language-tutoring app and has finished cataloguing her recurring work.

Anthropic's Founder's Playbook for building an AI-native startup answers this for Launch stage founders, those turning early traction into a sustainable growth engine. Once the operational audit, an inventory of the founder's tasks, decisions and workflows, is complete, the playbook advises using Claude Cowork to design the workflow logic for the automation candidates.

That logic has four parts: what triggers each workflow, what the decision rules are, what the output looks like, and where it goes when it's done. Mei would work through all four for each candidate. One of the playbook's Launch exit criteria is that operations run without founder bottlenecks, with processes and automation in place.